AI agents built on reliable data, customer segmentation and data innovation all fall within the scope of one consultancy in the Claude Marketplace's service partner directory. Its stated aim is to help businesses make use of trusted data and build stronger customer relationships. The consultancy works with Salesforce and Snowflake, sits at the Select tier, and is named Accelerize360 Inc.